After a quarter spent tidying up alerts and on-call practices, a site reliability lead worries that things will drift back as new services ship. She wants a way to keep checking the team's monitoring and incident handling over time instead of in one big cleanup.

The Datadog connector's listing on Claude's marketplace speaks to this. It says users can "Run agentic loops to ensure you continue to maintain good observability and service management posture." An agentic loop is a repeated cycle in which the AI agent takes a step, looks at the result and continues. Observability posture means how well a team can see into its systems. The claim comes from the listing itself. Her team uses Datadog, so she can add the connector to Claude and use such loops against that telemetry.